# Incident runbook: the MCP tunnel's CA has already been revoked

Use this runbook when a Claude Enterprise MCP tunnel needs a new certificate authority (CA) and the old one is revoked. The example is a Helm install named `tools-tunnel`.

**1. Handle a leaked connect token first.** If a connect token leaked, deploy the new token before starting on the CA.

**2. Pick the usual procedure.** Revocation doesn't change the choice, which follows from what you supplied at deployment. Helm values with `caSecret` mean replacing your own CA, and `serverCertSecret` means replacing your server certificate's CA. This install sets neither, so it replaces the CA that setup created. On Docker Compose, those cases are `--ca-dir`, no flag, and `--register-ca` on the `setup` service.

**3. Adjust the names.** Helm commands assume `values.yaml` and the name `mcp-tunnel`. An install with another name swaps its name in throughout, so `tools-tunnel` appears below.

**4. Store the setup token.** This procedure needs one, created by an Owner under **Setup tokens** in claude.ai. Clear any old Secret, then paste the token at the prompt:

```bash
kubectl -n tools-tunnel delete secret tunnel-setup --ignore-not-found
(
  printf 'Setup token: '; read -rs TOKEN; echo
  [ -n "$TOKEN" ] && printf %s "$TOKEN" |
    kubectl -n tools-tunnel create secret generic tunnel-setup \
      --from-file=setup-token=/dev/stdin
)
```

Success looks like `secret/tunnel-setup created`.

**5. Work through the remaining steps** of the procedure as written, up to the final revocation.

**6. Change the ending.** Skip revoking the old CA. The token cleanup stays: whenever the procedure used a setup token, an Owner revokes it, and on Helm you delete the `tunnel-setup` Secret.